`healthy`, `last_checked_at`, and `removal_started` accompany `type` in the Admin API `status` object of a customer-owned Amazon S3 bucket in Enterprise Frontier Safeguards (beta). `healthy` says whether the bucket passed its latest check, and `last_checked_at` gives the time that check ran. These two appear when the type is `available`, `active`, or `draining`. `removal_started` is an extra field for `draining` and is `true` once a delete has begun. Because a daily check with no result leaves `healthy` unchanged, don't rely on it alone.